**The two browser authorizations in the Sentry triage quickstart**

The guided setup of the Sentry triage quickstart (`managed-agents/sentry` in anthropics/claude-quickstarts) involves two browser authorizations. The first signs in Sentry's Agent Plugin for Claude Code. The second opens while `./agents/setup.sh` runs, and it is expected. Claude Code owns the plugin's OAuth session and does not share it, whereas scheduled Claude Managed Agents sessions need a credential of their own stored in an Anthropic vault.